Ingrid manages laptops for a chain of hotels. She wrote a script that copies a folder of guest-reply instructions onto each machine, next to the ones that staff made for Claude themselves. The folder keeps vanishing.

Claude Desktop on third-party (3P) is removing it. The app keeps its own record of the skills that each user creates or uploads, and it removes a skill folder that the record doesn't list. A folder dropped in by a script was never created or uploaded by the user, so it isn't on the record.

To deliver skills to users, Ingrid puts them in a plugin, a package that can bundle skills along with other extensions. She then distributes the plugin through a plugin marketplace in git or over HTTPS. Without a git server or file host, she can deploy plugins from a directory on each device.